**Drawbacks of an agent**

An agent on Claude Platform, a build where Claude chooses each next step and which tools to use, has drawbacks to weigh. It costs more, and its mistakes can build on each other. The freedom to choose that makes an agent useful also makes it harder to test. Since it may run for many steps, the developer needs some trust in its decisions.